**How to prepare Claude in Amazon Bedrock for production traffic**

These steps cover capacity, logging and support for Claude in Amazon Bedrock, which serves the Messages API on the `bedrock-mantle` endpoint.

**1. Compare expected load with the quota.** Quotas are counted in tokens per minute (TPM). The default is 2 million input TPM. If your estimate is 4 million input TPM, you need an increase, and the request falls within the range that needs no additional Anthropic approval: up to 5 million input TPM and 500,000 output TPM.

**2. Treat request rate as a separate limit.** AWS enforces requests-per-minute (RPM) limits on the Bedrock side. Ask AWS Support when RPM needs adjusting.

**3. Set log retention.** The service emits logs to both CloudWatch and CloudTrail. Anthropic recommends keeping activity logs on at least a 30-day rolling basis, so that you can understand usage patterns and investigate potential issues. Data handling for the service is governed by Amazon Bedrock.

**4. Plan fallback in your own code.** Server-side fallback through the `fallbacks` parameter does not exist on `bedrock-mantle`. Use the client-side fallback pattern.

**5. Capture what support will ask for.** Help comes from AWS Support or your AWS account team. Record the `request-id` from every failed API response, and send it along with your AWS account ID when you open a case.